**When a tool has no native Claude connector, isn't on Zapier, and I've already looked at its API, does the build-connector skill just give up?**

No, there is one more check. In Anthropic's small-business plugin (GitHub repository anthropics/knowledge-work-plugins), the build-connector skill's `discovery.md` sets an order for finding a way to reach a business tool: Claude native connectors first, then Zapier, then a documented API, and fourth a scheduled export, meaning a report or file the tool sends out by itself on a timetable. The guide describes that fourth step as "Underrated and often the best answer." Only if the scheduled export also comes up empty does Claude move to the fifth case, where nothing exists at all.